**To build my learning context document, do I open an AI chat first and let it interview me?**

Not as the first step. In Claude Academy's AI Fluency for Students course, preparation begins with a self-reflection that you do before engaging with AI, so that you clarify your own position as a learner. The estimated time is 5 minutes. It covers three areas: academic context, learning style and challenges, and AI experience and goals. The reflection prepares your personal learning context document, a reusable record of your learning context and goals for future AI collaborations. When you do share information with an AI, be careful, and protect your privacy and the privacy of others.